**A private marketplace clone that fails without asking for a password**

Adding a private plugin marketplace to Claude Code over HTTPS can end in a failed clone with no credential prompt. This happens when git would need to ask for a credential: Claude Code disables git's prompts and askpass programs for the clone, so even a `GIT_ASKPASS` setting goes unused. The credential has to be available without asking. Git credential helpers supply it, and working setups include the macOS Keychain, `git-credential-store`, and access configured through `gh auth login`.